A team adapting Claude to its own material may want two things: a model that keeps its general knowledge, and a model that makes good use of outside content such as retrieved documents. Fine-tuning falls short on both counts in the comparison recorded in Anthropic's Claude Cookbook guide on retrieval augmented generation (July 2, 2024). It risks catastrophic forgetting, and it is the less effective way to help a model understand external content. The approach that the comparison favors on both points is prompt engineering.